**Keeping MCP tools working after the connector is disabled**

A developer whose organization has blocked `mcp_servers` requests still has a way to give Claude tools from a Model Context Protocol (MCP) server. The application manages the MCP connection itself and converts the server's tools with the Anthropic SDK's client-side MCP helpers, such as `mcpTools` in TypeScript or `async_mcp_tool` in Python. This works because self-run clients fall outside the reach of the Claude Console setting for the beta MCP connector, **Allow access to the MCP connector**.